A C# app for a community theater manages props, casting, and rehearsal rooms through several custom tools. While moving to Claude Opus 5.6, its developer plans to tighten all of them in one sweep.

Strict tool use, enabled with `strict: true`, should be applied tool by tool. It suits only custom tools whose `input_schema` fits the JSON Schema limitations. That field is `InputSchema` in C# and Go, and `inputSchema` in Java and PHP. One such limitation is that every object sets `additionalProperties: false`, so an object inside the casting tool's schema needs it just as the outer object does.

Two more jobs come with strict tools. The developer removes nonstandard schema keywords, and the code handles output that fails the schema. On Claude Opus 5.6 such a response can have the stop reason `schema_enforcement_failed`, while Amazon Bedrock returns an error instead.